Late on a Friday, a freelance developer named Kofi has his server running, yet Zoom's event notifications never reach his handlers. He registered the bare address of his server as the callback. The Rivet SDK skill in the partner-built Zoom plugin for Claude points to a requirement worth checking first. After validating Zoom's Rivet sample repositories, the skill recorded that webhook callbacks, the requests that deliver events to an app, require this endpoint suffix:

```
/zoom/events
```

Kofi's fix is to make the callback address end in `/zoom/events`. If his app has more than one module, the port deserves a look too, because the same validation found that multi-module Rivet samples use a unique port per module. The address he registers should therefore combine the right module's port with the required suffix.